# Troubleshooting Claude Duet: Stalled Work, Crowded Threads and Poor Fit

These entries cover everyday problems with Claude Duet, a proactive agent that keeps work moving while you are away.

**You come back and the work is waiting on a simple yes.**
Set a standing rule, which means telling Claude Duet once which steps it can take on its own. Begin with steps that are easy to undo, and add further rules as you review its work. A standing rule does not remove every check-in, because Claude Duet is still designed to check in before high-risk actions.

**One subject is taking over your main thread.**
Start a channel for that topic. A channel is a separate thread that has the same memory.

**Attention goes to something other than what you care about most.**
Claude Duet can see deadlines in your connected apps, but only you know what matters most. Tell it what is urgent, explain why, and say what can wait.

**Replies aren't organized the way you like.**
How you like to communicate is also something only you know, and Claude Duet is better at helping with your goals once it has those preferences. When a reply is organized in a way that suits you, ask for that format from now on. Claude Duet has memory, so feedback and direction can make it more tailored to you.

**An update takes too long to understand.**
Ask for a visual. A timeline or a chart helps when you want to grasp something quickly.